**I'm new to picking between Claude models and would love a real example. How did the Rocket.new team figure out which one to use for what?**

Rocket, which generates websites from a single prompt, began on Claude's chat interface. CEO Vishal Virani described it in Anthropic's case study: "I ran the same basic prompt across models to see what the output looked like." That taught him which model suited which kind of query, when to use deep thinking mode and when to turn it off. The team's next step was the API. There it built an internal evaluation tool in which engineers run permutation combinations of model settings, score the results side by side and vet the quality of the code.